Counsel reading the daily digest sees individual tickets only where review is likely; tickets with legal sign-off and harmless UI, infra or copy changes are reduced to counts under "Already reviewed (FYI)" and "On the calendar but looks fine". An entry under "Likely needs review" gives the ship date and cause, as in this template line, where PIA means privacy impact assessment:

```
• [TICKET-789] [Title] — ships [date] — mentions [privacy keyword] — PIA likely required
```

Other entries cite a calibration pattern or an AI component, and a day with nothing to review gets a brief all-clear. This is the "Launch radar" format of launch-watcher in Anthropic's claude-for-legal product-legal plugin.